Fatima maintains a sales team's meeting tracker that must listen to Zoom all day, yet the credential it connects with lasts one hour. She needs it replaced before it lapses.

The example `ZoomWebSocketClient` in the partner-built Zoom plugin (Anthropic's knowledge-work-plugins repository) schedules a refresh of its Server-to-Server OAuth access token 5 minutes (300000 ms) before expiry:

```javascript
scheduleTokenRefresh() {
  const refreshIn = this.tokenExpiry - Date.now() - 300000; // 5 min before expiry
  setTimeout(() => this.refreshToken(), refreshIn);
}

async refreshToken() {
  await this.getAccessToken();
  // Close and reconnect with new token
  this.ws?.close(1000);
  await this.connect();
}
```

When the timer fires, `refreshToken()` gets a new token, closes the existing socket with code 1000 (normal closure) and calls `connect()` again. The token is passed as `access_token` in the connection URL, so the client opens a fresh connection to use a new one.